# Support thread: "I can't find a Test setup button"

A software company offers Claude to its own customers. One customer is hosting the Amazon S3 bucket for Enterprise Frontier Safeguards (EFS), using a CloudFormation stack and the `OrganizationId` that the company supplied.

**Customer:** The template's comments say to press "Test setup" in the Claude Console. Should I ask Anthropic for a login?

**Company support:** No. Because the `OrganizationId` came from us, wherever the file mentions the Console or sends you to Anthropic, you come to us. We register the bucket and we press "Test setup". We need your AWS account ID, the bucket name and the region before you deploy, and a message once you have deployed.

**Customer:** I haven't deployed yet. `UserProfileId` defaults to empty, so can I skip it?

**Company support:** Please don't. The bucket is for you alone, so add this to the end of the deploy command:

```bash
UserProfileId=<your uprof_ ID>
```

We have your `uprof_` ID. With it, the roles accept only the calls Anthropic makes for you. Left empty, they accept calls for our whole organization, which can include our other customers. The rule is the same if we run the deploy for you. If your copy of the file already has a `UserProfileId` written in, pass that identical value.

**Customer:** Could I deploy now and fix values later?

**Company support:** That route is costly. A wrong `RoleDigest`, the 20-character value in the role names, is corrected before "Test setup" passes by deleting the stack and its unused bucket and redeploying. Later, changing `UserProfileId`, `OrganizationId` or `BucketName` cuts off Anthropic's access. Also name the stack `anthropic-storage-<RoleDigest value>`, or you get an `Fn::Select` error with nothing changed. If you already have a stack under another name, it cannot take this file, so keep it as it is and tell us.